Ibrahim is prototyping a bike-repair scheduling server on his desktop and has opened a tunnel so Claude can reach it. Each attempt is refused with `Invalid Host:` followed by the tunnel's address, and he wants the smallest change that lets these requests through.

His server uses `createMcpExpressApp()` from the MCP (Model Context Protocol) TypeScript SDK, whose DNS rebinding protection accepts only `localhost`, `127.0.0.1`, and `[::1]` in the `Host` header. While testing through the tunnel as a custom connector in Claude, he passes the tunnel's hostname in `allowedHosts`:

```js
const app = createMcpExpressApp({ allowedHosts: ['localhost', '127.0.0.1', 'abc123.example.com'] });
```

Ibrahim replaces `abc123.example.com` with his tunnel's hostname. Because the tunnel exposes his local server to the public internet, he leaves authentication enabled while it runs and shuts the tunnel down once he's done testing.